**Thinking summary shows up late when streaming Claude Sonnet 5.6**

*We stream from Claude Sonnet 5.6 and our UI just sits there for ages, then the thinking summary lands. I expected it to trickle in live. Which option makes it arrive sooner?*

No option does. On Claude Sonnet 5.6 and Claude Opus 5.6, each thinking summary is sent once the reasoning has ended, and no request setting alters that timing. Keep the stream open and wait for it.

Two beta features can fill the gap in your UI. If you want a progress indicator while Claude thinks, stream an estimated token count. If you want users to see what Claude is working on, request thinking titles in place of summaries by setting `display` to `"titles"` in `thinking`. Not every block gets a title.